**Q: We don't use Limble, and our maintenance system isn't connected to anything yet. What would we lose from the Claude for Manufacturing morning report?**

One line. The daily-production-report skill in Anthropic's Claude for Manufacturing plugin reads a CMMS (maintenance management system) connector, with Limble as the worked example. If Limble isn't included or no CMMS connector is live, the report loses its "maintenance work orders in progress" line, a degradation the skill calls minor.

Claude is told to replace that line from the maintenance export where one exists, or to omit it and say so. A silently empty section is ruled out, because it reads as "no open maintenance" rather than "we could not see it."